**We're moving an advisor setup from the Messages API server tool to Claude Managed Agents. What survives the move and what needs rewriting?**

Rewrite the configuration and the code that receives advice. In Managed Agents (beta), the advisor is the `advisor` setting in the `multiagent` block, `{"type": "enabled", "model": "..."}`, and it has no `max_uses`, `max_tokens` or `caching` fields. Advice doesn't arrive as `advisor_tool_result` blocks either; it reaches the primary thread as thread events, specifically `agent.thread_message_received`.

Two things stay the same. The split between plaintext and redacted results mirrors the Messages API tool, so an advisor model that redacts there also redacts here. Valid agent and advisor pairs follow the same model compatibility table. Note that Amazon Bedrock's Managed Agents offering has no advisor models.